**We attach the same memory store to lots of agent sessions. Do I have to download every session and dig through its resources to find which ones use it?**

There's no need to scan them yourself. List Sessions (`GET /v1/sessions`) in the Claude API's Managed Agents beta accepts a `memory_store_id` query parameter. It returns sessions whose `resources` contain a `memory_store` with that memory store ID.

```bash
curl "https://api.anthropic.com/v1/sessions?memory_store_id=$MEMORY_STORE_ID" \
    -H 'anthropic-version: 2026-10-21' \
    -H 'anthropic-beta: managed-agents-2026-04-01' \
    -H "Authorization: Bearer $ANTHROPIC_API_KEY"
```

Here `MEMORY_STORE_ID` holds the ID of your store. The parameter is an optional string. Since archived sessions are excluded by default, add `include_archived=true` if those should count as well.